When Claude Desktop runs on a third-party platform, the setup steps for Cowork (local mode) in a HIPAA-ready organization are the wrong starting point, and the administrator should read the Legal and compliance page instead. Third-party deployments are out of reach of the setting those steps prepare for. That setting is the HIPAA configuration, a term that covers both the unified version on Claude Enterprise plans and the earlier one for local Claude Code and Cowork sessions.